A finance student building a habit of reading earnings previews asks which historical figures sit behind one, and how far back they go.

For reports made with the `earnings-preview-single` skill in the S&P Global plugin (anthropics/financial-services repository), the answer is in Phase 5, Financial Data Collection. Claude gathers the last 8 quarters of financials by calling `get_financial_line_item_from_identifiers`, a function of the S&P Global MCP (`kfinance`), with these parameters:

```
period_type="quarterly"
num_periods=8
```

It does so for six line items: `revenue`, `gross_profit`, `operating_income`, `ebitda`, `net_income` and `diluted_eps`. After each line item call returns, Claude appends the raw values to `/tmp/earnings-preview/financials.csv`. Phase 6 later reads that file back to calculate derived metrics such as gross margin, operating margin and year-over-year revenue growth.